**Q: Every Agent SDK plugin example I see has `type: "local"`. What other types are there, and can I load more than one plugin at a time?**

There are no other types. The `type` field of each plugin entry must be `"local"`, which is the single value the Claude Agent SDK accepts. The SDK loads plugins from local file system paths that you list in the `plugins` option, with one entry per plugin.

Loading several at once is supported, and they can live in different locations. In the Python Agent SDK, for example:

```python
from claude_agent_sdk import ClaudeAgentOptions

options = ClaudeAgentOptions(
    plugins=[
        {"type": "local", "path": "./my-plugin"},
        {"type": "local", "path": "/absolute/path/to/another-plugin"},
    ]
)
```

The TypeScript Agent SDK takes the same kind of list under `options.plugins`.